**I keep seeing Chatbase among the Claude marketplace plugins. I've never used it. What kind of company is it, and do I need developers to set up a bot?**

By its own description in the Claude marketplace listing, Chatbase is an AI customer support platform and AI agent builder aimed at customer service and customer experience. Teams use it to train AI chatbots on their own documents, their help center and their private data. The listing calls this a no-code knowledge base, meaning the bot's knowledge comes from content you supply rather than from code you write. The marketplace plugin is the piece that connects Claude to a Chatbase workspace; the chatbots themselves are Chatbase's product.